"Claude Code for Semiconductor Teams" is an on-demand webinar with Anthropic's Applied AI team, and Anthropic describes it as "built specifically for semiconductor engineers and leadership." The intended audience covers several roles. Anthropic names people who work in design, in verification and in physical implementation, along with people who are driving AI innovation across their organization. Both engineers and leaders at semiconductor organizations are therefore addressed by the same session.